**Reserved names: `ship`, `ship-local`, `steward`**

`ship`, `ship-local`, and `steward` are examples of names that Claude Code's built-in commands reserve. The built-in `/ship` opens a pull request or merge request and then keeps working on it from your session, and `/steward` starts that ongoing work, called a watch, on a pull request that's already open. A custom skill or command that takes one of the reserved names can fail to load. When that happens, Claude Code prints a message, for example `to use your /ship, turn ship-local off in skillOverrides`.